**Effort as a two-way control**

Effort is a per-request level on Claude Platform that trades cost for intelligence, and it can be moved either way. If quality is fine and costs are too high, try a lower effort on the model you already use. If quality falls short after such a reduction, restore the earlier level. When effort was never lowered and quality is still insufficient, try the next model tier up at that model's default effort.